Suppose Acme and a second customer have both linked their Claude organizations to a developer's app under Linked billing (beta). The developer wants a credential that can charge Claude API requests to Acme but never to the second customer. Such a credential must be treated as the app's operator service account, the non-human account that alone can bill linked customers, while being confined to one customer. Acme's own OAuth access token has both properties.